**Receiving a predicted next prompt from a Claude Code stream**

A program that reads Claude Code's streamed output can be given a prediction of what the user will ask next. The prediction arrives as a `prompt_suggestion` message after a turn that generates one, so the program shouldn't count on seeing it: a very short conversation may yield nothing. Turn it on with `--prompt-suggestions`, which works only together with `--print`, `--output-format stream-json`, and `--verbose`:

```bash
claude -p --prompt-suggestions --output-format stream-json --verbose "query"
```